**Seven years for review files in the EFS bucket is more than we want. If I lower it, that only affects new files, yes?**

No. A new `ReviewExpiryDays` value in the Enterprise Frontier Safeguards (EFS) CloudFormation template also applies to files already in the bucket, so lowering it can expire older files and remove earlier versions.

The parameter defaults to 2555 days, about 7 years, and accepts 1 to 9999. It governs every object whose name starts with `review-`, counted from the time the object is written or replaced; summaries go sooner if `TranscriptsExpiryDays` is shorter. A file expires even when its review isn't complete, so choose a number at least 8 days longer than the time to respond to a case. Ask Anthropic for that time.